Lifecycle events of a dynamic workflow run's threads, meaning `session.thread_created` and the `session.thread_status_*` events, are cross-posted to the primary thread in Claude Managed Agents (beta). Message events are not. Thread webhooks are sent for these threads too, as for any child thread. Because their status events share a stream with the primary thread's own, `session_thread_id` is how a client tells them apart. Run threads differ from other child threads in that they don't count toward the 25-child-thread limit.